# Clicked or called: how Claude Code deep links get opened

A Claude Code deep link is a URL beginning with `claude-cli://open` that starts Claude Code in a new terminal window, optionally in a chosen directory and with text waiting in the prompt box. Two uses are common. The link can sit in a document as a Markdown link, or a shell script, alias or automation can open it as a command.

An incident runbook is the typical document. The engineer on triage clicks once and lands in the right repository with a prepared investigation prompt, which is not sent until they press Enter. This depends on the platform that renders the runbook allowing custom URL schemes.

The command form needs no click. A script calls the operating system's URL-opening command and passes the link as its argument. When that succeeds, a fresh terminal window appears with Claude Code running and the prompt pre-filled.

Both forms depend on a handler, the operating system's record that `claude-cli://` URLs belong to Claude Code. On macOS, Linux and Windows, Claude Code registers it after either of these events:

- You send anything to an interactive `claude` session. An ordinary message counts, and so does `/help`.
- You start Claude Code in agent view, for example with `claude agents`, in a folder you have trusted.

Launching an interactive session and sending nothing leaves the handler unregistered.

A `claude-cli://` link leads to a terminal. People who want to land in the editor have a separate route, because the Claude Code VS Code extension registers a handler of its own at `vscode://anthropic.claude-code/open`. That URL opens a Claude Code editor tab in place of a terminal window.